Background about a document, such as who wrote it or which edition it is, can be useful to the model without belonging in the quoted evidence. A Claude API `document` block with citations enabled has a place for such information that stays out of cited content. The document's name goes in `title`, and the background goes in `context`, as this Python block for a Files API upload shows:

```python
{
    "type": "document",
    "source": {"type": "file", "file_id": file_id},
    "title": "Style Guide",
    "context": "Second edition, written by the editorial team",
    "citations": {"enabled": True},
}
```